Three teammates share one mistyped address for a hosted MCP server, a service that gives Claude Code extra tools, yet their screenshots show three different errors. Their lead, Daniel, wonders whether he has three bugs to chase.

All three can come from one `404 Not Found` response, because Claude Code's wording for it changed across versions:

- From v2.1.219, the message is `MCP endpoint not found at <origin>. Check the URL in your MCP config.`, naming the origin without the path.
- Before v2.1.219, that message included the URL's path along with the origin.
- Before v2.1.191, a `404` produced a generic `Error POSTing to endpoint` message with no URL in it.

Daniel can have each person run `claude mcp get <name>` for the full URL, compare the path with the server's documented endpoint, then remove and re-add the server correctly.